Tomás, an operations engineer at a game studio, keeps an Admin API key in his password manager. He plans to use it in a script that looks up one of the outside identity providers his organization has registered with the Claude API.

That key is the wrong credential. The Get Federation Issuer endpoint, `GET /v1/organizations/federation_issuers/{federation_issuer_id}`, returns a federation issuer (a registered external OIDC identity provider), and it does not accept Admin API keys. It requires an OAuth access token that carries the `org:admin` scope.

Tomás can get such a token by running `ant auth login --scope org:admin`, or from a workload identity federation rule. His script then sends the token as the bearer credential in the `Authorization` header.